A car-wash chain's debug logger masks the `x-api-key` header before writing requests to disk. After the team moved its membership-support agent to a newer SDK release, the developer notices that the header has vanished from the logs, although every call still succeeds.

The key has moved to a different header. Claude Managed Agents (beta) endpoints accept the API key in either of two forms:

```
x-api-key: <key>
```

```
Authorization: Bearer <key>
```

The SDK releases that send `anthropic-version: 2026-10-21` use the Bearer form, which explains the logs. The masking rule should therefore cover `Authorization` as well as `x-api-key`, since the chain's older hand-written requests may keep using the first form. Whichever form carries the key, each request still needs `anthropic-version`, and Managed Agents endpoints also need `anthropic-beta`.